**A fictional alert thread used as a test fixture**

An invented incident that runs from alert to resolution in a few messages is one kind of test material in the On-Call Kit, a reference implementation for putting Claude in a team's incident channel. One such thread follows a frozen queue: an `mq-stall` alert fires on 2026-05-30, and a responder searches the logs.

```
grep 'lease\|lock' coordinator.log
```

A stale lease left by a coordinator deploy turns out to be the cause, and clearing it is the fix. None of this really happened, as the label "FICTIONAL — test fixture" makes clear. The file is INC-2016.md, under `test-fixtures/corpus/threads/` in the GitHub repository anthropics/oncall-kit.